**We deploy through a cloud provider instead of calling the Claude API directly. Are message threads offered there, and can I build an admin view of active threads?**

Message threads, in beta, are available on four platforms: the Claude API, Claude Platform on AWS, Claude Models on Google Cloud (Anthropic managed), and Claude in Microsoft Foundry. You use them by adding the `thread` parameter and the `message-threads-2026-08-12` beta header to a Messages API request.

An admin view can't be built from server data, because no API exists to list, read, or delete a thread. Record the conversations and response `id` values in your own application if you want to display them. The API deletes a thread no more than 1 hour after its last use.